**Who approves bills: not the report**

Approving a vendor bill, rejecting one, or marking it ready to sync are write actions available in Ramp, and a report must never perform them. In Anthropic's Small Business plugin they are the job of `ap-processor`, a separate skill. When Claude builds a report with the report-builder skill, its access to Ramp stays read-only, which still covers vendor bill detail, spend analytics asked in natural language, and real balances with history for business and treasury accounts.